**One shared tool list, and one endpoint with no slow tools**

Our services share a `tools` constant that includes the async-tools wait entry. The FAQ endpoint (`claude-haiku-5-5`, Messages API) never sends `status: "running"`, so surely it can skip the `wait` handler?

**Answer:** It can't. With the wait tool (`wait_20261101`) in `tools`, `claude-haiku-5-5` can call `wait` in any response, even when no call is running, and your application has to answer. The call arrives like any tool that you run, with a `stop_reason` of `tool_use` and a `tool_use` block named `wait`.

Either handle it there or give that endpoint a list without the entry. The SDK's tool runner won't cover it: it doesn't support async tools and answers with an error such as `Error: Tool 'wait' not found`.